**Q: Which error codes can the code execution text editor return in a Claude API response?**

In a response from the Claude API's beta Create a Message endpoint (`POST /v1/messages`), a failed text editor operation appears as a `text_editor_code_execution_tool_result_error` object in the `content` of a `text_editor_code_execution_tool_result` block. Its `error_code` takes one of five values:

- `invalid_tool_input`
- `unavailable`
- `too_many_requests`
- `execution_time_exceeded`
- `file_not_found`

The object also has an `error_message` field, which is either a string or null. Code that logs or displays the message should handle the null case and can fall back on `error_code`.

```json
{
  "type": "text_editor_code_execution_tool_result_error",
  "error_code": "file_not_found",
  "error_message": null
}
```